Knowing when to stop reading is the client's job with a Claude Managed Agents event stream. PHP code leaves the loop once the session has gone idle without needing anything from the client, or once the session has been terminated. Only the first case calls for a look at the stop reason. Expressed against the PHP SDK's beta events, the checks are on `session.status_idle` with a stop reason other than `requires_action`, and on `session.status_terminated` by itself.

```php
$idleAndDone = $event->type === 'session.status_idle'
    && $event->stopReason->type !== 'requires_action';
$terminated = $event->type === 'session.status_terminated';

if ($idleAndDone || $terminated) {
    break;
}
```